**Our cheaper Claude API configuration won on the eval. Is it safe to switch production over today?**

Put a shadow-run in between. That means running the winning configuration on live traffic alongside the current one before you cut over. The eval evidence settles whether each change is kept or reverted; the shadow-run is the step before cutover that tries the result on real traffic. Plan for the cost: while it lasts, a shadow-run roughly doubles production spend, so get it approved separately from the budget for your eval runs. Don't retire the eval at cutover either. Leave it running afterward, and check the savings in the usage and cost reports once the switch is made.